Service provider details is the step of the Claude custom SAML app in the Google Admin console where Claude's values are entered for Google Workspace single sign-on (SSO). The admin copies in the ACS URL and the Entity ID, both shown in the WorkOS setup flow within the Claude organization's settings. Name ID format is set to EMAIL, and Name ID is set to Basic Information > Primary email. Clicking "Next" then leads to attribute mapping.